# Decision guide: message another Claude Code session, or resume one?

Claude Code's cross-session messaging (v2.1.224 or later on macOS and Linux including WSL 2, v2.1.234 or later on native Windows, subject to provider requirements) lets Claude list your other sessions and send them text, whether they are local, on another machine, or in the cloud. The test for using it is whether one session holds something that another needs in the middle of its task.

**Choose messaging when:**

- One session found a breaking change or made a decision. Claude summarizes it for the session working on the affected area, so you don't re-explain it there.
- Several sessions work the same repository in separate worktrees, and the others should hear what landed.
- A migration or test run is taking a long time. It can report back to the session you are watching, or you can ask it from there.
- The session you need to reach runs on a different machine or in the cloud.
- A session is stuck on a question that another session has just settled.

**Ask for an idle notice when** you only want to know that work has stopped. Claude can request one notice for the next time the other session goes idle or exits. This works only for sessions on the same machine and needs v2.1.236 or later in both.

**Resume the session instead when** you want the whole conversation or its context. Messages carry only the text one Claude wrote, never history or files.

**Before relying on it,** note that a delivered message counts toward usage just as a typed prompt does. The receiver can answer with the `SendMessage` tool, but exceptions exist for replies from other machines and cloud sessions, and where messages are refused or `SendMessage` has been removed.